**Domain claiming in the Claude Enterprise setup order**

Domain claiming is the Claude Enterprise step that routes everyone signing in with a company's email domain into the company's organization. It is the last of four must-do prerequisites before group setup. The three ahead of it are assigning at least two members the Owner role directly, connecting the identity provider with single sign-on enforced, and setting up the provisioning app in the identity provider. Claiming waits for the earlier groundwork because every person on the domain needs a way to sign in once their account moves.